**Q: I'm tidying our list of allowed models. Claude Opus 4.1 is old but still works if we pin the dated ID, right?**

Pinning the ID doesn't help. Claude Opus 4.1 was retired on August 5, 2026, and from that date all Claude API requests to `claude-opus-4-1-20250805` began returning an error. Take it off the list and search your code for any remaining references, since each one is a failing call.

The replacement Anthropic recommended at retirement was Claude Opus 5, model ID `claude-opus-5`. One exception was offered: researchers can request ongoing access to Claude Opus 4.1 through the External Researcher Access Program.